**Q: Which Contact fields does crm-autopilot write in Salesforce?**

Four. The `crm-autopilot` skill in Anthropic's small-business plugin limits its writes on a Salesforce `Contact` to these fields:

- `Email` is the primary identifier for lookup and dedupe, and it is always set on creation.
- `FirstName` comes from the email signature or calendar invite if available.
- `LastName` is required by Salesforce and comes from the signature or invite.
- `AccountId` links the contact to a company. It is set only when the company is unambiguous, meaning an existing Account matches the email domain. Otherwise it stays blank and the skill tells Claude to say so.

No other contact field is written. `OwnerId`, `LeadSource` and any custom field are treated as user-managed.